Keeping both roles inside the Sonnet line is possible when Claude Sonnet 5.5 does the task: it can be advised by Sonnet 5.6 (`claude-sonnet-5-6`) or by Sonnet 5.5 (`claude-sonnet-5-5`). It also accepts Opus 5.6, Opus 5.5, Opus 5, and the 5.2, 5.1 and 5 versions of Mythos and Fable, but not Opus 4.8, 4.7 or 4.6. The feature is the Messages API advisor tool, in beta, and this Python definition is valid for a Sonnet 5.5 executor:

```python
tools = [
    {
        "type": "advisor_20260301",
        "name": "advisor",
        "model": "claude-sonnet-5-6",
    }
]
```